**An error about the body that is really about headers**

Suppose the code path that retries refusals builds its own client and enables a different set of betas than the original call did. The Claude API may answer with `fallback_credit_token: request body (including render-shaping fields such as tool_choice/thinking) does not match the original refused request`, although the JSON is unchanged. The wording mentions the body, but an unmatched beta can trigger it as well. Aligning the betas across the refused request and its retry is the remedy in fallback credit (`fallback-credit-2026-07-01`, beta).